# Code Mode reasons that name a plugin or a mod

`it doesn't yet work with the plugin` and `it doesn't yet work with an installed mod` are reasons Claude Code shows when Code Mode, its experimental feature for making tool calls from JavaScript, didn't start. Both can be fixed by updating Claude Code to meet Code Mode's mods requirement. To stay on your version, run `/plugin`. For the first reason, disable each plugin that the reason names, and ask your administrator to turn off any that your organization turned on. For the second, disable each mod you installed.